The new tunnel client in a no-gap Docker Compose change for a Claude Enterprise MCP tunnel changes where calls can go as soon as it connects. The no-gap method runs a second Compose project next to the first on one host. From the moment the second project's tunnel client is connected, either project can take a member's call. The first project is stopped only in the last step, after the new one has been tested with tool calls from Claude.